**Q: The field is called `subject_prefix`, so I assumed `repo:my-org/` would match anything starting with that. My Claude API federation rule isn't applying, though. What's wrong?**

Despite the name, `match.subject_prefix` is an exact match by default. It is compared with the `sub` (subject) claim of the verified JWT, and it becomes a prefix match only when the value ends with `*`.

This value matches one subject exactly:

```json
"subject_prefix": "repo:my-org/my-repo:ref:refs/heads/main"
```

This one matches any subject that begins with `repo:my-org/`:

```json
"subject_prefix": "repo:my-org/*"
```

The value can be up to 1024 characters long. A wildcard-only value like `*` does not satisfy the requirement that `match` contain at least one of `subject_prefix`, `claims` or `condition`.